**Limits on each GPU job and logs that outlast a kill**

When a deadline kills a Kubernetes Job, its log should still be readable, so each job command copies its output to `/work/logs/` with tee. The Job itself is fenced in by an `activeDeadlineSeconds`, `backoffLimit: 0`, limits on CPU, memory and GPU, and `automountServiceAccountToken: false`, and it mounts no secrets and uses no network. On Slurm the counterpart is a `--time` option in every script and a log written to the shared folder. Binder Gauntlet, the binder design guide in Anthropic's anthropics/life-sciences repository, gathers these requirements under the cluster rule "Bounded jobs only."